Tokens and a certificate authority (CA) left on a cluster or host, along with a tunnel stack that is still running, are what remain of a Claude Enterprise MCP tunnel that nobody has removed. Getting rid of them means carrying out the tunnel removal procedure, which stops the stack and deletes the stored credentials. Decide carefully before starting, because removing an MCP tunnel is a permanent action.